# Code review: registering a researcher sub-agent (Claude Agent SDK, Python)

**Submitted options for `ClaudeAgentOptions`:**

```python
research_tools = [
    "mcp__research__search_company_news",
    "mcp__research__get_company_financials",
    "mcp__research__get_recent_press_releases",
    "mcp__research__get_competitive_landscape",
]

agents={
    "researcher": AgentDefinition(
        description="Helper",
        prompt="Research the company the user mentioned earlier.",
        tools=research_tools,
    ),
},
allowed_tools=research_tools,
```

**The shape is right.** Sub-agents, the workers that a main agent delegates to, belong in the `agents` option as a dict of names mapped to `AgentDefinition` objects.

**Add `"Task"` to `allowed_tools`.** The main agent reaches a sub-agent by calling the `Task` tool, as in `Task(subagent_type="researcher", prompt="...")`, so that name goes in the list alongside the research tools.

**Rewrite `description`.** This field tells the orchestrating agent when to use the sub-agent, and "Helper" gives it nothing to go on.

**Fix `prompt`.** This field is the sub-agent's system prompt, and it refers to something that the researcher cannot see. On a `Task` call, the SDK starts a completely isolated conversation with the sub-agent's own system prompt, tool allowlist and model. Only the main agent holds the conversation history. The researcher gets just the text passed to `Task`, so the company name has to arrive in that text.

**Consider `model`.** The override is optional, and `"haiku"` gives a cheap and fast worker.

**Keep `tools` as it is.** That list is the researcher's own allowlist.

**Revised version, with the second sub-agent's definition elided:**

```python
agents={
    "researcher": AgentDefinition(
        description="Gathers raw information about a company...",
        prompt="You are a thorough research analyst...",
        tools=research_tools,
        model="haiku",
    ),
    "fact_checker": AgentDefinition(...),
},
allowed_tools=["Task"] + research_tools,
```

Once invoked, the researcher runs to completion, and the main agent is handed nothing except its final answer.